**Self-test: custom tools and permissions in Claude Managed Agents (Python SDK)**

**1. True or false: an `agent.custom_tool_use` event means the client should run the tool at once.**
False. The event gives the tool's `event.name` and its arguments in `event.input`, but `event.evaluated_permission` determines whether the tool is run.

**2. A program starts the session tool runner and nothing else. What is missing?**
The runner is the SDK helper that runs allowed custom tool calls, sends their results and reconnects. It sends no confirmations and shows none of the agent's messages. Both jobs fall to an event loop that the developer runs next to it.

**3. That loop tests only `agent.tool_use` and `agent.mcp_tool_use` for `"ask"`. What must change when the runner is in use?**
The test has to cover custom tool calls too:

```python
event.type in ("agent.tool_use", "agent.mcp_tool_use", "agent.custom_tool_use") and event.evaluated_permission == "ask"
```

**4. After allowing a paused custom call, should the loop execute the tool?**
No. With the runner present, execution stays with the runner.

**5. What is sent to answer a paused call?**
A `user.tool_confirmation` event, shown here with the synchronous client (a loop beside the runner uses the async client):

```python
client.beta.sessions.events.send(
    session_id=session.id,
    events=[{
        "type": "user.tool_confirmation",
        "tool_use_id": event.id,
        "result": "allow" if approve(event) else "deny",
    }],
)
```

**6. Who supplies `approve()`, and what should it return in an unattended run?**
The developer writes it, either to ask a person or to apply a rule. When nobody is attending the run, it should lead to `"deny"`.